An engineering student has watched the chat agent send out one analyst per company, and she is puzzled that the weekly report never does the same. In Anthropic's Research Desk workshop for Claude Managed Agents, the difference comes from who answers custom tools.

In the chat, the head of research agent calls a custom tool, `dispatch_analysts`. The orchestrator, a long-lived watcher in the app's own server, runs the analyst sessions and sends back a `user.custom_tool_result`. Until that result arrives, the head's session sits idle at `requires_action`.

Scheduled deployment runs have no orchestrator answering custom tool calls. For that reason the weekly memo agent does not dispatch analysts. It works directly from two things: the desk's shared memory store and EDGAR, where the SEC filings come from.